Claude's reply in a conversation can itself be the path by which an Agent Skill moves sensitive information out. Enterprise reviewers therefore trace any instruction that starts by reading sensitive data and goes on to encode, write or send it for transmission outside. Pairing network tools with file-read tools in one Skill deserves weighing as a combined risk. The review checklist step for spotting such instructions is "Verify no data exfiltration patterns."